**How many API calls for "summarize this PDF"?**

*I'm sketching error handling for a Rust tool and need to know where the Claude API gets called. With the Files API, does the upload travel together with my prompt in one request?*

Count two calls. The Anthropic Rust SDK uploads the file first and returns an object with an `id`. A separate message request then points at that `id` from one of its content blocks.

```rust
// Call 1: upload
let file = client.files().upload(upload).await?;

let question = MessageParam::user([
    DocumentBlockParam::from_file_id(&file.id).into(),
    ContentBlockParam::text("Summarize this report."),
]);
let params = MessageCreateParams::new("claude-opus-5-6", [question], 16000);

// Call 2: message
println!("{}", client.messages().create(params).await?.text());
```

Here `upload` is an `Upload` value built beforehand, for instance with `Upload::from_path`. Both calls end in `.await?`, so your error handling has to cover each of them.